**Showing announcements when Claude Code starts**

Displaying announcements at the moment Claude Code starts up has been configurable since version 2.0.32. That release, which also reversed the deprecation of output styles after community feedback, added a setting for exactly this purpose. The name of the setting is:

```
companyAnnouncements
```